A change-approval board at a freight-invoicing company wants a one-screen outline before it lets anyone touch the cluster that hosts the firm's agents. Those agents run on self-hosted Claude Managed Agents in Google Kubernetes Engine (GKE), whose automatic upgrades replace the Agent Sandbox add-on's `v1alpha1` API with `v1beta1`.

The move to `v1beta1` consists of six steps in a fixed order:

1. Get GKE to serve both APIs.
2. Edit each sandbox values file.
3. Switch each environment.
4. Store every object as `v1beta1`.
5. Record `v1beta1` as the only stored version.
6. Update owner references.

A check of the migration follows the sixth step. The board should note that Kubernetes doesn't verify that step 4 finished before step 5 runs. The outline also doesn't fit a cluster already on 1.37.2-gke.1325000 or later, which needs recovery and shouldn't start with the move.